`client.Messages.Create` and the rest of the `client.Messages.*` path cover several content and header features in the Claude API C# SDK with no need for the beta client. The list includes vision, citations, search results, mid-conversation system messages, and request and response headers. All of these use non-beta types, so the matching `MessageCreateParams` is the one in `Anthropic.Models.Messages`.

```csharp
using Anthropic;
using Anthropic.Models.Messages;

AnthropicClient client = new();
var message = await client.Messages.Create(new MessageCreateParams
{
    Model = "claude-opus-5-6",
    MaxTokens = 1024,
    Messages = [ new UserMessageParam { Content = "Hello, Claude" } ],
});
```